**Decision guide: choosing a material price in quote-build**

The quote-build skill in Anthropic's Claude for Manufacturing plugin computes material cost as quantity × price and then adds a scrap allowance, which covers the stock that is bought but ends up cut away or ruined. The questions below follow the skill's order of preference for the price.

**Is there an actual purchase price?** Use it, and cite its PO (purchase order) number and date. The skill ranks this first because it is the best basis available and the only one that reflects what this plant actually pays.

**If not, is there a current supplier quote?** Use it, and give its validity period.

**Is standard cost all that exists?** Price from it and label it with its rank: "standard cost (3rd preference, no actual-cost comparable)". Add the reminder that standard cost does not say whether the last job of this kind made money.

**Is the intake form missing?** Build anyway. A part and a quantity stated in conversation count as a minimal intake; all other fields are null and go on the missing register. Claude is told to work from the highest preference available and label it, because the estimator asked for a buildup and stopping at the absent form hands back nothing.

**How old is the price?** Whichever basis is chosen, its date is always stated. Material markets move, so a quote resting on a price from eight months ago is a different number from one built last week.

**Is the price volatile?** Say so, and add a validity caveat to the quote.